**Q: My code assumes that `response.stop_sequence is None` means the Claude API sent `null`. That's safe in the Python SDK, right?**

No. The Anthropic Python SDK gives a documented response field the value `None` in two cases: when the API returned `null`, and when the API left the field out entirely. To distinguish them, check whether the field name appears in the response's `model_fields_set`.

```python
from anthropic import Anthropic

client = Anthropic()

response = client.messages.create(
    model="claude-opus-5-6",
    max_tokens=1024,
    messages=[{"role": "user", "content": "Hello"}],
)
if response.stop_sequence is None:
    if "stop_sequence" not in response.model_fields_set:
        print("field was not in the response")
    else:
        print("field was null")
```

A `None` field whose name is absent from `model_fields_set` was missing. If the name is present, the value was null.